**I usually pin my plugin's marketplace source with a `sha`. Can I keep doing that and still offer older tagged releases to Claude Code users my newest release doesn't support?**

No, leave the source unpinned for this setup. Omit both `ref` and `sha` from the source in your marketplace entry so that Claude Code can find an earlier release for users outside the newest release's `engines` range.

A relative-path source such as `"./"` needs an instruction for your users: tell them to add the marketplace's git repository without a ref such as `#stable`. For example:

```bash
claude plugin marketplace add your-org/your-marketplace
```

The rule covers `github`, `url`, `git-subdir`, and relative-path sources, and those users need Claude Code v2.1.323 or later.